**Running an implementation plan in batches**

Carrying out an implementation plan in batches, with checkpoints for review, is one of the tasks that the Superpowers skills framework handles in Claude Code. A user who wants this invokes the matching skill through a slash command. The Claude marketplace page for the Superpowers plugin names that command as:

```
/execute-plan
```